**Error handling in Claude Agent SDK tools**

A Claude Agent SDK tool (a Python function decorated with `@tool`) that calls a real API has to expect failures: such APIs time out, apply rate limits and return 500 errors. The tool should catch these and return a helpful error message in the `text` field of its result rather than raising. The agent can work with a message such as "search failed, try again". An uncaught exception, by contrast, crashes the agent.